**Project instructions when CLAUDE.md is missing**

A project without a CLAUDE.md file could still give Claude Code its instructions after September 18, 2026. Version 2.1.277 added a substitute that Claude Code read in that situation, and users who wanted different behavior could open `/config` and change the "Project instructions" entry. The file that Claude Code turned to was AGENTS.md.